An engineering-exam prep company regenerates worked solutions each term, using roughly 4 million input tokens and 1 million output tokens. Its estimate sheet has a separate blank row for every Opus version from 4 through 5, and an intern has been asked to fill them in.

For asynchronous bulk work through the Message Batches API, two rates cover all those rows (MTok means million tokens). Claude Opus 4.5, Opus 4.6, Opus 4.7, Opus 4.8 and Opus 5 each cost $2.50 / MTok input and $12.50 / MTok output, so the job totals $22.50.

Claude Opus 4.1 and Claude Opus 4 are listed at triple that: $7.50 / MTok input and $37.50 / MTok output, or $67.50. Both rows need a warning. Opus 4.1 is retired except on Claude Models on Google Cloud (Google managed) and Bedrock, and Opus 4 is retired except on Claude Models on Google Cloud (Google managed).